Before the bootstrap step can be run, a participant's organization has to be added to the research preview; that is a firm requirement. The earlier steps are cloning the repository, changing into `cwc-workshops/agents-that-remember`, running `cp .env.example .env`, and putting an `ANTHROPIC_API_KEY` in the new `.env` file. With preview access in place, two commands finish the job:

```bash
./scripts/bootstrap.sh
source .bootstrap-vars
```

These are the setup instructions for Anthropic's "Agents that remember" workshop from Code with Claude 2026.